**Review comments on a draft guide to using Claude at work**

A colleague on the Claude Team plan drafted four rules for new staff. The reviewer's comments follow each one.

**Draft rule 1: "Begin with the fastest model."**
Claude Opus is the default on Team, as it is on Pro, Max and Ultra, and Anthropic recommends starting there for most coding and knowledge work. Rewrite this to say: start on Opus, then move up or down depending on the scope and complexity of the work and on how much cost and speed matter.

**Draft rule 2: "If the answer is poor, switch model and raise effort."**
This changes two things at once, so nobody learns which one helped. It also skips a step. Staff should first check that the prompt and files gave Claude what it needed. After that they change one setting at a time, beginning with effort, the setting that signals how hard the model should work.

**Draft rule 3: "Task length alone decides the model."**
Length is one of two early signals. The questions are how long the work would take without AI and how clear the correct output is. A more capable model tends to help most with longer projects and less clear outputs. Add that stakes, ease of verifying the work and the speed needed also matter.

**Draft rule 4: "Pick a model once and keep it."**
A new Claude model, or a newer version of the current one, is a reason to look again. Staff should retry ambitious tasks that previously hit a ceiling, run their regular tasks across models, and check whether the more capable model gives equal results at lower effort, which might cost less.